**Reducing how often the model thinks without disabling thinking**

A developer might want Claude Sonnet 5 to think on multistep problems yet answer directly the rest of the time. A large or complex system prompt can push the model toward thinking more frequently than that. The prompt can note that thinking adds latency, limit it to cases where it meaningfully improves answer quality, and favor a direct response when in doubt. Performance should be measured before and after the edit. This works because the triggering behavior of adaptive thinking is steerable.